**Q: My understanding is that a monitoring plan is supposed to be driven by risk. Does the NIH/FDA template in Anthropic's clinical-trial-protocol skill see it that way?**

Yes. The template for Phase 2 and 3 trials, included with the skill in the anthropics/healthcare GitHub repository, says a clinical monitoring plan (CMP) "ordinarily should focus on preventing or mitigating important and likely risks, identified by a risk assessment, to critical data and processes." The risk assessment identifies the risks, and the CMP, the separate document that details how site monitoring is carried out, concentrates on those that are important and likely. The word "ordinarily" is part of the guidance, which appears in Section 10.1.7, Clinical Monitoring.